**Q: I had the impression that the Baremetrics plugin for Claude offers only one metrics tool, a summary, and nothing for cohorts. Is that right?**

No. The Baremetrics plugin in the Claude marketplace has four tools with metrics in their names: `get_metrics_summary`, `get_metric`, `get_metric_customers` and `get_metric_plans`. The summary tool you have in mind is only the first of them. Note the spelling: `get_metrics_summary` uses the plural "metrics", while the other three use the singular "metric". Cohorts are covered as well, by a separate tool named `get_cohorts`. These five belong to the plugin's 17 tools, which give Claude read-only access to Baremetrics SaaS analytics.